`https://api.anthropic.com/v1/compliance/activities` is the Compliance API Activity Feed endpoint, and an incremental read is a GET to it with two headers and two query parameters:

```bash
curl --fail-with-body -sS -G \
  "https://api.anthropic.com/v1/compliance/activities" \
  -H "x-api-key: $ANTHROPIC_COMPLIANCE_ACCESS_KEY" \
  -H "anthropic-version: 2026-10-21" \
  --data-urlencode "limit=5000" \
  --data-urlencode "before_id=activity_01DeFgHjKmNpQrStUvWxYzAb"
```

The `before_id` value is the `first_id` of an earlier response. A saved cursor survives key rotation, so it remains usable after the key in `x-api-key` has been rotated.